Devika trains sales staff over Zoom and spends most of each session showing slides. She would like her note-taking tool to comment on what appears on her shared screen, and her developer had planned to use a free model for everything.

That plan has a gap. According to the Zoom plugin's guide to AI integration with RTMS (Zoom's feed of meeting media, documented in the anthropics/knowledge-work-plugins repository), the free models available through OpenRouter, named as Gemma, Qwen and DeepSeek, have no image support. The impact the guide lists is that they "Can't analyze screen shares."

The guide suggests two ways forward: use a paid model, or skip image analysis. Since the slides are what Devika cares about, the paid model is the option that fits. A team that only wanted notes on the spoken discussion could take the other route and leave screen shares out.